**Enforcing versus auditing: two problems compared**

Anthropic and Google Cloud's webinar "Claude on Google Cloud: Monitoring and Securing Agents at Scale" separates two problems that security and IT teams face with autonomous agents. Both arise, the webinar says, because such agents now act across systems, operate at scale, and make decisions with no manual human review. The topics that it teaches can be sorted under the two problems.

| | Enforcing | Auditing |
|---|---|---|
| Question | What is the agent allowed to do, and how is that enforced? | What did the agent actually do, and how is that traced? |
| Concern | Permitted behavior | Actual behavior |
| Technologies | Agent Identity, Cloud IAM, Agent Gateway, Model Armor | Claude Agent SDK, OpenTelemetry, Google Cloud Observability |

**Enforcing.** Agent Identity, Cloud IAM, and Agent Gateway are taught together as the way to give every agent its own scoped identity. Policies built with them work at two levels, per agent and per user. Model Armor deals with threats while the agent is running. According to the webinar, it is designed to detect and block three of them at runtime: prompt injection, tool poisoning, and data leakage.

**Auditing.** For the record of what happened, the webinar turns to Anthropic's Claude Agent SDK. It describes the SDK as emitting two kinds of output, OpenTelemetry traces and audit events, with Google Cloud Observability as their destination.

The two columns differ in what they give a team. The first sets and applies limits on an agent, while the second supplies traces and audit events showing the actions that the agent took.